Mark Pike, Associate General Counsel at Anthropic, stated the aim behind his team's adoption of Claude in a December 2025 article: "The goal was to turn the legal team from 'the department of no' into cross-functional thought partners." He also made an argument about the effect on the rest of a company. In his view, legal teams that get excited about AI stop being the blocker for wider adoption, and other teams see the work and realize they can do it too.